`stream.text_stream` is the iterator in the Anthropic Python SDK that yields the text of a streaming Claude Messages API response piece by piece. With the web search tool in the request, the same loop prints Claude's words as they arrive. The `stream` object comes from a `with client.messages.stream(...)` block, and each piece is printed with `end=""` and `flush=True`.

```python
client = anthropic.Anthropic()

with client.messages.stream(
    model="claude-opus-5-6",
    max_tokens=1024,
    tools=[{"type": "web_search_20250305", "name": "web_search", "max_uses": 5}],
    messages=[
        {"role": "user", "content": "What is the weather like in New York City today?"}
    ],
) as stream:
    for text in stream.text_stream:
        print(text, end="", flush=True)
```